# Seeing what is filling a Claude Code context window

Nikolai's Claude Code sessions fill up sooner than he expects. He suspects a tool or an oversized memory file, but so far he has only guessed.

The `/context [all]` command shows current context usage as a colored grid. It also offers optimization suggestions for context-heavy tools, memory bloat, and capacity warnings:

```
/context
```

If the conversation has exceeded the context window, the output includes a warning showing how far over the limit he is and which command frees space.

Nikolai works in fullscreen mode, where `/context` collapses the per-item breakdown to keep the grid visible. To see the individual items, he passes `all`, which expands the breakdown:

```
/context all
```

With the expanded list in view, he can check his suspicions against what is actually taking up space.